A logistics company's internal tools team keeps a folder of dispatch instructions, a few saved prompts and a connection to its fleet database. Today each piece is passed around by chat message, and new hires never end up with the full set.

For a Claude Enterprise organization, the thing that bundles these pieces is a plugin: a package that extends Claude for the organization's members. One plugin can hold any combination of six component types: skills, commands, agents, hooks, MCP servers and CLIs. The team's instructions become a skill, the saved prompts become commands, and the database connection becomes an MCP server.

The team uploads the package through the Plugins API with `POST /v1/organizations/plugins`, using an Enterprise Admin API key with the `write:plugins` scope. A plugin lives in a container called a marketplace, and its name must be unique within that marketplace.